The Morningstar connector for Claude comes with six tools, according to its page in the Claude marketplace. In the order listed, they are:

- `morningstar-id-lookup-tool`
- `morningstar-data-tool`
- `morningstar-analyst-research-tool`
- `morningstar-articles-tool`
- `morningstar-screener-tool`
- `morningstar-fund-holdings-tool`

Every one of the six names begins with `morningstar-` and ends with `-tool`.